**Q: I've left `betas` unset on my `anthropic_beta_deployment` data source. My understanding is that the Managed Agents beta value still goes out in the header without my listing it. Correct?**

A: Correct. The `anthropic_beta_deployment` data source in the Anthropic Terraform provider always sends `managed-agents-2026-04-01` in the `anthropic-beta` header, so it doesn't need to appear in your configuration. The data source's optional `betas` argument, a List of String, is additive: it names further values to send on top of `managed-agents-2026-04-01` and the provider's own `betas`. The header values therefore come from three places: the always-sent Managed Agents value, the provider-level `betas`, and the `betas` on this data source.